The `CODE_OF_CONDUCT.md` file of the GitHub repository anthropics/claude-code-playground is a Contributor Covenant Code of Conduct. Its text is adapted from version 2.1 of the Contributor Covenant, and its Community Impact Guidelines, the part that decides consequences for violations, were inspired by Mozilla's code of conduct enforcement ladder. The repository it governs is a collection of Claude Code setups, skills and demos maintained by the Anthropic DevRel team.